Three kinds of help interest the developer of a language school's course-building agent: churning through hundreds of exercises at once, handing single jobs to a helper, and consulting another model mid-task. She wants to know which of them she gets without asking.

In Claude Managed Agents (beta header `managed-agents-2026-04-01`), they match the three members of a `multiagent` block of type `multiagent_20261001`:

- `workflows` controls dynamic workflows, programs the agent writes to run many agents in phases. Omitted at creation, it is enabled.
- `subagents` holds the roster of listed agents and governs direct delegation. Omitted, it is also enabled.
- `advisor` names an advisor model that the agent consults mid-turn. Omitted, it is disabled.

A minimal block therefore gives her the first two. The third needs `advisor: {"type": "enabled", "model": ...}`. Amazon Bedrock supports only the older `coordinator` type and has no advisor models.